**My coworker and I are both on Claude Max. Her message box has no "Chat" or "Cowork" options, but mine still does. What setting am I missing?**

You aren't missing one. The new Claude experience, which merges Claude Cowork and chat, is being released in stages, and there is nothing for you to enable. Two accounts on the same plan can get it at different times. On Pro, Max or Ultra, seeing "Chat" and "Cowork" options in the message box simply means your account hasn't moved over yet. Keep using chat and Cowork as you do now in the meantime. The change is one-way on those three plans: after your account has the new experience, you can't return to separate "Chat" and "Cowork" options.